Claude Tag, the Slack form of Claude for Team and Enterprise organizations, reports its progress inside the thread where it was given a task. As it works, it posts a checklist there, with entries such as "Done: Pulled p99 latency from Datadog" and "In progress: Opening a pull request with the fix…". The request, the checklist and the results all stay visible to the channel.